**Q: Am I right that if I re-rate a matter's risk, or log a regulator's subpoena, Anthropic's litigation-legal plugin will ask me to revisit materiality?**

Yes, both cases trigger a prompt in `/matter-update`, the plugin's skill for logging developments on a matter. A risk re-assessment, meaning a change in severity or likelihood, brings up a prompt built on the idea that materiality should track risk: "Risk moved. Materiality should track." It shows the current value of the `materiality` field and asks whether to reclassify.

Regulatory or enforcement developments have their own prompt. It says that regulator action, such as a subpoena, CID or enforcement notice, usually triggers disclosure analysis, then shows the current value and asks whether to change it.